Getting a printed reply from `claude-opus-5-6` inside Azure Functions takes a Microsoft Entra token, four Anthropic IDs from the environment, and one message request with `max_tokens=1024` through the Anthropic Python SDK.

```python
import os

import anthropic
import requests
from anthropic import WorkloadIdentityCredentials


def fetch_entra_token() -> str:
    response = requests.get(
        os.environ["IDENTITY_ENDPOINT"],
        headers={"X-IDENTITY-HEADER": os.environ["IDENTITY_HEADER"]},
        params={"api-version": "2019-08-01", "resource": "api://<APP_ID>"},
        timeout=5,
    )
    response.raise_for_status()
    return response.json()["access_token"]


client = anthropic.Anthropic(
    credentials=WorkloadIdentityCredentials(
        identity_token_provider=fetch_entra_token,
        federation_rule_id=os.environ["ANTHROPIC_FEDERATION_RULE_ID"],
        organization_id=os.environ["ANTHROPIC_ORGANIZATION_ID"],
        service_account_id=os.environ["ANTHROPIC_SERVICE_ACCOUNT_ID"],
        workspace_id=os.environ.get("ANTHROPIC_WORKSPACE_ID"),
    ),
)

message = client.messages.create(
    model="claude-opus-5-6",
    max_tokens=1024,
    messages=[{"role": "user", "content": "Hello from Azure"}],
)
print(next(block.text for block in message.content if block.type == "text"))
```

Only the workspace ID is looked up with `.get()`. The object that gathers these values is `WorkloadIdentityCredentials`, passed as `credentials`.